Suppose an application has to trim a prompt to a target length, choose which Claude model should receive a request, or keep its traffic within rate limits and its costs under control. Each of these decisions goes better when the size of the message is known before Claude receives it. The Claude API provides that measurement in advance, as an estimated total of input tokens. The feature is called token counting, and its method is `messages/count_tokens`.